**Template: announcement to staff before file screening begins on claude.ai**

*For administrators of a Claude Enterprise organization that is turning on file checks, the Inference hooks feature (beta) that sends upload details to the organization's AI security server.*

Colleagues,

Our security server will start reviewing some of the files that you upload to Claude, and it can refuse them.

**When it happens.** The review starts as soon as you attach a file. Its details go to our server at that moment, before you send the message.

**Which attachments.** Files attached in a chat or a project are covered, including chats in the unified Claude experience, Claude Desktop and the mobile apps. So are connector attachments that are stored as files, such as images. The new version of projects isn't always checked, and other kinds of upload might not be.

**An exception for text and code.** The app can read a plain text or code file itself and send the text along with your message, which is the usual behavior in the unified Claude experience. That text gets no file check and can be stored before our server answers. If the app also uploads a copy and our server denies it, the text might still go through.

**What a refusal looks like.** You will usually see the reason that our server gives (its `deny_reason`), followed by our custom blocked prompt message. Some screens and older app versions can show a general error or no text at all. The refused file isn't sent, and you might need to remove it before you can send what you typed.